To keep bills down, a developer at a community radio network wrapped her Claude Code usage report in a cache that refreshes only once a week. She worried that each fetch of the metrics would add a charge.

The caution isn't needed on cost grounds: calling the Claude Code Analytics API costs nothing. She can refresh daily, page through results, or re-request past dates for free.

The money figures inside the response describe something else. `estimated_cost.amount` is the estimated cost of the Claude Code usage itself for a given model, in US cents, so `113` means $1.13.

A sensible schedule follows from the data rather than price: metrics are daily aggregates, and responses include only data older than 1 hour. Access still requires Admin API credentials, such as a Console Admin API key.